**Reference: the tools of the Pathmode plugin, sorted by name**

The Pathmode plugin in the Claude marketplace lists 22 tools under a single "Tools" heading. Pathmode connects AI agents to a product team's Intent Layer, and half of the tool names contain the word "intent". The table sorts the tools by the words in their names. This grouping is a reading aid, since the marketplace page presents one flat list.

| Group | Count | Tools |
|---|---|---|
| Intent | 11 | `get_current_intent`, `list_intents`, `get_intent`, `get_intent_relations`, `search_intents`, `analyze_intent_graph`, `create_intent`, `update_intent`, `update_intent_status`, `intent_save`, `intent_export` |
| Context, prompt and workspace | 5 | `export_context`, `sync_context`, `get_agent_prompt`, `get_workspace`, `get_constitution` |
| Evidence | 3 | `query_evidence`, `create_evidence`, `link_evidence` |
| Implementation | 3 | `log_implementation_note`, `record_implementation_finding`, `verify_implementation` |

A few naming details help in telling the tools apart. Twenty of the names begin with a verb, such as get, list, create or verify. The two exceptions are `intent_save` and `intent_export`, which put the noun first. The word "export" appears in two separate tools, `export_context` and `intent_export`. Likewise, `update_intent` and `update_intent_status` are two distinct entries, as are `get_intent` and `get_current_intent`.

Six names start with `get_`: three in the intent group and three in the context, prompt and workspace group. Two names start with `create_`, one for intents and one for evidence.